**Appendices and upkeep after a document is done**

Appendices can add depth while keeping the main text from bloating, and one of them might link to the conversation with Claude in which the document was written, letting readers follow how it was developed. Once real readers send feedback, the document should be updated. Claude is instructed to offer these three pieces of advice on completion by doc-coauthoring, the document-writing skill in Anthropic's anthropics/skills repository on GitHub.